Two size problems can stop a fetch by the web fetch tool on Claude Platform. A PDF may have enough pages or bytes to take the whole request over the PDF page or size limits. Alternatively, the URL may return something that is neither text, HTML nor PDF, and the API estimates that it won't fit in the remaining context window. That estimate isn't applied to fetches from dynamic filtering, where Claude's code filters content first. Both problems are reported with the error code `content_too_large`.